To add or remove a custom field from a conversation with Claude, there are the tools `create_custom_field` and `delete_custom_field`. To set up or take down a custom feed of web visits, there are `create_web_visits_custom_feed` and `delete_web_visits_custom_feed`. Each object thus has one create tool and one delete tool, and all four appear in the tool list of the Leadfeeder connector on the Claude marketplace.